When you need different content in a Claude Code plugin catalog and your update attempt ends in `Marketplace '<name>' is seed-managed (<dir>)`, the fix lies with someone else. An operator filled that catalog, called a marketplace, in advance using `CLAUDE_CODE_PLUGIN_SEED_DIR`, and Claude Code won't modify it because it is read-only. Take the request to the maintainer of the seed image, who is the person to update a seed-managed marketplace.